**Claude for Word: shared context across Microsoft 365 apps**

Claude for Word, the Microsoft Word add-in generally available on Pro, Max, Team, and Enterprise plans, shares context with Claude for Excel, PowerPoint, and Outlook. As a result, a single conversation can span the user's open document, workbook, deck, and inbox. Saved Instructions work differently: those set in Word apply only to Word and are separate from the ones set in Excel or PowerPoint.